# Worked example: sorting the results of a Message Batch

A developer submits three product descriptions to the Claude API as a Message Batch. For each request she creates a `custom_id` string: `sku-100`, `sku-101` and `sku-102`. She gives every request a different value because a `custom_id` must be unique within its batch.

She then calls `GET /v1/messages/batches/{message_batch_id}/results`, which streams back a `.jsonl` file. Each line is a JSON object with the result of one request. In this listing the contents of `message` and `error` are abbreviated as `{...}`:

```
{"custom_id": "sku-102", "result": {"type": "succeeded", "message": {...}}}
{"custom_id": "sku-100", "result": {"type": "errored", "error": {...}}}
{"custom_id": "sku-101", "result": {"type": "expired"}}
```

Each line is a `MessageBatchIndividualResponse`, made of a `custom_id` and a `result`. That type covers a single line and not the whole response.

Her Python script, which uses only the standard library, reads the saved file and sorts lines by the result's `type`. Four values are possible, `"succeeded"`, `"errored"`, `"canceled"` and `"expired"`, so it prepares a list for each:

```python
import json

ids = {"succeeded": [], "errored": [], "canceled": [], "expired": []}
messages = {}

with open("results.jsonl") as f:
    for line in f:
        item = json.loads(line)
        result = item["result"]
        ids[result["type"]].append(item["custom_id"])
        if result["type"] == "succeeded":
            messages[item["custom_id"]] = result["message"]
```

For this file, `messages` ends up with one entry, under `sku-102`. Its value is the `Message` object that a succeeded result carries in its `message` field. The ID `sku-100` lands in the errored list and `sku-101` in the expired list.